**One check for a single helper, another for everything**

Oluwaseun builds internal tools and has two scripts. One screens database commands and matters only when his query helper in Claude Code is working. The other should run on shell commands wherever they come from. He isn't sure where each belongs.

Both are hooks, commands that Claude Code runs at events such as `PreToolUse`. For subagents, the specialized helpers Claude delegates to, hooks can be configured in two places. Hooks in the subagent's frontmatter run only while that subagent is active. Hooks in `settings.json` are session-wide and also fire inside subagents.

So the database script goes into the frontmatter of the query subagent's markdown file, and the general script goes into `settings.json`. If the subagent is project-level, its frontmatter hooks need the workspace trust dialog accepted for the folder that contains the agent file.